**Q: New to Claude Tag here. If I bring Claude into a private channel, does it start from zero, or does it remember what our company already taught it?**

It does not start from zero. Claude Tag keeps workspace notes, which are the notes Claude has saved in public channels, and a private channel benefits from them. The flow runs in one direction only: the private channel draws on workspace notes without adding to them. Anything Claude learns while working in your private channel is saved to that channel's own notes instead, so confidential context from your group cannot surface in someone else's channel.